**Timeline: Code w/ Claude in 2026**

This timeline follows Anthropic's annual developer conference, Code w/ Claude, as Anthropic described it in a recap dated May 12, 2026.

**San Francisco.** Over two days, developers, engineers, and founders attended keynotes, breakout sessions, and workshops with the teams building Claude. CPO Ami Vora moderated a fireside chat with Dario Amodei, Co-founder and CEO, and Daniela Amodei, Co-founder and President. Claude Code's creator, Boris Cherny, presented as well. Among the announcements, Anthropic said it had doubled Claude Code's rate limits and raised API limits for Claude Opus, with the aim of letting developers, startups, and enterprises build more reliably at scale.

**May 12, 2026.** Anthropic published its recap. By then, both limit increases were live, and recordings of the keynotes and breakout sessions were on YouTube. Those talks went behind the scenes of building Claude with Anthropic teams. They also showed how customers including Asana, Cursor, GitHub, Replit, and Vercel are designing production-ready agents.

**May 20-21, London (planned).** The recap named London as a coming stop for the conference.

**June 5-6, Tokyo (planned).** Tokyo was announced alongside London. In announcing the two events, Anthropic said that all Day 1 keynotes and breakout sessions would be streamed live.